**`PermissionDenied` and prompt hooks**

On the Claude Code hook event `PermissionDenied`, an `ok: false` response from a prompt hook (`type: "prompt"`) has no effect, because the denial has already happened. The only output this event reads is `hookSpecificOutput.retry`. Prompt hooks and agent hooks cannot set that field, so use a command hook when you need to return `retry`.